A finance partner for an engineering department is planning next quarter's budget. The security team wants weekly vulnerability scans of a handful of small services and one very large monorepo, and she asks how the cost works and how to cap it.

The scans would come from Claude Security, Anthropic's hosted scheduled scanning for GitHub repositories, in public beta for Claude Enterprise organizations as of August 21, 2026. Anthropic's AI-native SDLC playbook says scans are billed on consumption at Claude Mythos 5 rates, Mythos 5 being the model that runs them. Claude Security requires Extra Usage to be turned on with a spend limit, and that limit is set centrally under the organization's admin controls. Since billing follows consumption, the playbook advises matching the limit to the size and number of repositories, so her figure should account for both the count of services and the monorepo's size.